**I generated a fresh GitHub personal access token. Using the Python SDK, how do I hand it to a Managed Agents session that's already live?**

It takes two calls in Claude Managed Agents (beta, header `managed-agents-2026-04-01`). First list the session's resources to find the ID of the mounted repository, then update that resource with the new token:

```python
listed = client.beta.sessions.resources.list(session.id)
repo_resource_id = listed.data[0].id

client.beta.sessions.resources.update(
    repo_resource_id,
    session_id=session.id,
    authorization_token="ghp_your_new_github_token",
)
```

The resource ID is the positional argument, while `session_id` and `authorization_token` are keyword arguments. `listed.data[0]` is the first resource in the list, so choose the matching entry if the session has several. The token is not echoed in API responses. Keep the replacement fine-grained and limited to the minimum permissions required.